**Q: Upgrading the Flutter Zoom Video SDK wrapper. Where do I start?**

Start by comparing the Flutter wrapper's version metadata and changelog with what the package actually contains. That is step one of the upgrade checklist on the Version Drift page for the Flutter Video SDK, part of the partner-built Zoom plugin in the anthropics/knowledge-work-plugins repository on GitHub. The wording there is "Compare wrapper version metadata and changelog with actual package content." In practice, you read what the version information and changelog claim, then check those claims against the package itself. The same page cautions that the wrapper, the native SDKs and the docs can drift independently. Four more steps follow this one, covering enum names and method signatures, the lifecycle, event constants and error mappings, and smoke tests.